# Claude compared with other models in Semgrep's evaluations

The cybersecurity company Semgrep runs its own evaluations to decide which large language model handles each security task. Staff Engineer Bence Nagy said the company benchmarks models on real-world data and keeps watching performance across more than 1,000 customers. Anthropic's case study of Semgrep reports how Claude fared in those comparisons.

| Test | Compared with | Reported outcome |
|---|---|---|
| False positive detection | GPT-4o | Claude ahead by 16% |
| Component tagging | GPT-4o | Claude ahead by 17% |
| All task-specific evaluations | The other models tested | Claude was unique in placing in the top 3 on every one |
| Vulnerability in an auto-generated file | The other models tested | Only Claude 3.7 Sonnet recognized it and pointed to the generating source |

The first two rows cover two of Semgrep's most important evaluations, and GPT-4o had been its top-performing model on them before. The case study attributes the first three rows to Claude without naming a version.

The last row rests on Nagy's account. "Claude 3.7 Sonnet demonstrated remarkable code analysis capabilities with deeper contextual understanding," he said. "It was the only model that recognized a vulnerability in an auto-generated file, advising developers to fix the generating source rather than editing the output file directly."

Running these comparisons is work Semgrep takes on itself. Chushi Li, Product Marketing Manager, described benchmarking and selection as the company's responsibility, "not the customer's." A customer may still ask for a particular model, though Li said most trust Semgrep to optimize and choose on a per-task basis.